On the eve of a company's results, a sell-side analyst wants visible proof that her preview was built on a complete data set, and she wants to be told if a piece went missing. The earnings-preview-single skill in the S&P Global plugin (Anthropic's financial-services repository) requires that proof in Phase 7, the report-writing step. After reading all the saved intermediate files, Claude must print a summary in an exact format that lists each of the 11 files as loaded, with a line count for the text files and a row count for the CSV files. It opens like this:

```
--- DATA FILE VERIFICATION ---
1. company-info.txt        ✓ loaded ([N] lines)
2. transcript-extracts.txt ✓ loaded ([N] lines)
3. financials.csv          ✓ loaded ([N] rows)
```

If any file is missing or empty, Claude is told to stop, tell the user which file failed, and not generate the report with missing data.